**Why one Claude search takes longer than another**

Two questions that both send Claude to the internet may finish after different waits, because how long a search takes can depend on how complex the query is. This variation is a recognized limitation of web search, the feature in the Claude apps with which models like Opus 5.5, Fable 5 and Sonnet 4.6 ground their responses in live, cited web content.